"What stops it from altering a case file while I'm only asking questions?" A litigation attorney put this to his colleague when their team considered linking Claude to Mitratech TeamConnect through the Mitratech Legal plugin.

The plugin's Claude marketplace listing answers in two parts. First, most of its tools, the individual operations that Claude can run, only read data. Second, the listing states: "Claude asks for your approval before any tool that creates, changes or deletes a record in TeamConnect." So if the attorney asks Claude to create a record, update a field or remove a record, the listing says Claude requests his approval before running that tool. The approval step covers all three kinds of write: creating, changing and deleting.